**`getUserAICallSummary` in the Zoom Phone API**

`getUserAICallSummary` is the Zoom Phone API operation summarized as "Get User AI Call Summary Detail". It is a GET request with two path parameters, `userId` and `aiCallSummaryId`. In the Phone reference of the partner-built Zoom plugin in Anthropic's knowledge-work-plugins repository, its path begins with the singular `/phone/user/`, whereas the other per-user endpoints in the Call Logs tag begin with the plural `/phone/users/`.

```
GET /phone/user/{userId}/ai_call_summary/{aiCallSummaryId}
```